Beta status and Enterprise exclusivity are separate properties of the administrative endpoints that a Claude Enterprise organization can call. Both apply to the Claude Tag API, the project tag endpoints and the Claude Code Managed Settings API. Groups, custom-role reads, Claude Academy enrollments, the Spend Limits API and the Plugins API are also limited to Enterprise. The beta IP allowlist endpoints are shared with Claude Console organizations. For usage and cost data, an Enterprise organization supplies a key with the `read:analytics` scope to the beta Usage and Cost Analytics API.